A parser that looks at one Claude API response at a time can meet a `web_fetch_tool_result` block with no call before it. This is normal after a turn that mixed an Anthropic-run server tool with one of your client tools: the call was delivered in the previous response and is not repeated. Keep the IDs of earlier `server_tool_use` blocks, ignore block order, and pair each result with its call through the result's `tool_use_id` field.